A task that touches a GitBook OpenAPI block or `{% openapi %}` block has a matching skill in the GitBook plugin from the Claude Marketplace. Authoring, configuring, structuring and troubleshooting OpenAPI/Swagger API reference docs inside GitBook all fall to it. The plugin lists this skill as write-openapi.